Actually stopping an action in Claude Code, as opposed to asking Claude politely to avoid it, takes code that executes first and can refuse to let the action through. That mechanism is the pre-tool-use hook. A line in the CLAUDE.md instruction file cannot do the same job, since CLAUDE.md is guidance with no enforcement behind it. Take pushing to main: a written rule depends on Claude reading and respecting it, whereas the hook blocks the push even when Claude attempts one.